**Troubleshooting: 400 errors after switching to Claude Opus 5.6**

*Symptom.* An application that calls the Claude API starts receiving 400 errors once its model ID is changed to `claude-opus-5-6`.

*Check the request settings.* Some settings can cause Claude Opus 5.6 to answer with a 400 error. Forced tool use, prefill, and sampling parameters are three examples, and the list does not necessarily end there. The migration guide for Opus 5.6 collects these settings under the heading "Request requirements", so compare your request-building code against that list.

*Check whether the conversation history was changed.* Adaptive thinking, in which the model decides how much to think, is always on for Claude Opus 5.6. If your application sends thinking blocks back to the API and has edited earlier turns of the conversation, the request can fail with a 400 error. Anthropic's topic for this behavior is called "preserved thinking". Look for any code that rewrites past messages before resending them.

*Check data retention.* Claude Opus 5.6 requires 30-day data retention unless the organization is eligible to use the model with zero data retention. On the Claude API, a request that falls short of this requirement also comes back as a 400.

*If the question is really about limits.* When you are unsure what the model supports or how large its limits are, you can ask from code. The Models API reports a Claude model's limits and capabilities programmatically.